# `options.upToMessageId` in `forkSession()`

`options.upToMessageId` tells `forkSession()`, the TypeScript Agent SDK function that copies a transcript into a new session, where the copy should end. The fork receives the transcript up to and including the message whose `uuid` matches. That `uuid` can be a value returned by `getSessionMessages()` or one you set yourself on a streamed `SDKUserMessage`. Leaving the option out copies the whole transcript.

```typescript
import { forkSession } from "@anthropic-ai/claude-agent-sdk";

// sessionId: session UUID; messageUuid: uuid of the last message to keep
const fork = await forkSession(sessionId, { upToMessageId: messageUuid });
```